Two different rejections of the `fallbacks` field can share one root, the beta named on the request. With no accepted `server-side-fallback` beta, the Claude API answers 400 with `fallbacks: Extra inputs are not permitted`. With `server-side-fallback-2026-06-01` and the value `"default"`, it answers 400 with `fallbacks: Input should be a valid array`, and supplying a list of entries is one way out. For both situations, the header that makes server-side fallback accept the request is `server-side-fallback-2026-07-01`.